Claude Haiku 5.5 appears twice in Anthropic's model pricing, once for each prompt-size tier. For prompts up to 100,000 tokens, base input costs $0.10 and output costs $0.50 per million tokens (MTok). For prompts over 100,000 tokens, base input costs $0.50 and output costs $2.50 per MTok. Claude Haiku 4.5 is listed just once, at $1 per MTok for base input and $5 per MTok for output, with no split by prompt size. All figures are in USD.